An online shop's catalog tool uses Claude to reorganize product listings, and the developer discovers errors only after the edits have been saved. The tool is built as an Agent Skill, a folder with a `SKILL.md` instruction file and scripts that Claude uses in a code execution environment. Complex, open-ended tasks leave room for mistakes, and the Skill authoring pattern that addresses this is called "plan-validate-execute". Claude first writes down what it intends to do as a plan in a structured format. A script then checks that plan, and execution follows only afterward.

The complete workflow has five stages: analyze → create plan file → validate plan → execute → verify. For the catalog, the instructions would have Claude examine the listings, save the proposed edits to a plan file, run the author's validation script on it, apply the edits, and finally check the result.